A retailer generates product descriptions in bulk with Claude Fable 5 and wants to send all of that traffic to the newer model on Monday. The engineer knows how much throughput the pipeline gets today and expects the same allowance afterward.

The model switch itself is one line in Python code that calls the Messages API:

```python
model = "claude-fable-5"  # Before
model = "claude-fable-5-2"  # After
```

The throughput expectation needs checking. Rate limits are not shared across these models in the way the engineer assumes. Claude Fable 5.1 and Claude Fable 5 share one rate limit, while Claude Fable 5.2 has its own, separate limit. What the pipeline sees on `claude-fable-5` therefore does not establish what it will get on `claude-fable-5-2`. The engineer should look up the rate limits for Claude Fable 5.2 before moving production traffic.